**Is there a searchable database of chats?**

Someone looking for a server-side or local index of conversation content in Claude Desktop on third-party (3P) will find none, because the app doesn't build one. Conversations are kept apart on disk, one directory each. Finding earlier content, for the user and for Claude alike, relies on an on-demand scan of those per-session files.